**A translation the naming rules don't cover**

A real-estate listings platform is launching its property-search assistant in Brazil and Japan. The localization team wants to translate the tagline that credits the underlying technology, and the developer can't tell whether a translated version is acceptable. He is about to post the question in the team chat and go with the majority.

The assistant runs on Claude Managed Agents, which is in beta. Its branding guidelines list three allowed forms: "Claude Agent", "Claude" within a menu already labeled "Agents", and "{YourAgentName} Powered by Claude". A translated tagline matches none of them word for word, which makes it a branding compliance question.

Such questions go to the Anthropic sales team at https://www.anthropic.com/contact-sales. The developer can send the proposed wording there. Meanwhile the launch can proceed under the platform's own name, because Claude branding is optional.